A platform engineer works in a tool that speaks the Model Context Protocol (MCP) but isn't one of the Claude apps. She wants Anthropic's free courses and tutorials reachable from it, and she was about to write the server entry by hand, guessing at field names.

The server behind the Claude Academy connector is a standard Streamable HTTP server, so other MCP clients can use it. It also hands out its own configuration. She opens this address in a browser:

```
https://academy.claude.com/mcp
```

The response is a JSON configuration snippet, ready to paste into her client's configuration. The server is read-only and needs no account, sign-in, or token, so she has no credentials to add.